**Checking the forecast with Claude**

Asking Claude "Should I bring an umbrella today?" works as a weather request even though the word "weather" never appears, and so does a plain "What's the weather in Tokyo?" What comes back depends on the platform. On a phone running Claude for iOS or Android, the current conditions and forecast arrive as text. On web and desktop, with web search enabled, Claude can present them visually for the location in question through its weather display, one of the widgets that show real-world data in the Claude apps.